Losing a turn doesn't mean losing the session when token retrieval breaks on a self-hosted Claude Managed Agents server. Under `oauth_exchange`, each short-lived model gateway token depends on an HTTP callback that you build and on your OAuth token endpoint. If either one fails, the turn stops and the session can still be used. The server log records the reason on a line that includes `credential supplier failed`, and the failure is reported as a `session.error` event whose type is `model_request_failed_error`.